**Q: Drawing up firewall rules for self-hosted Claude Managed Agents. Do I need an inbound path for Anthropic support, and a path from the server to each worker?**

You need neither. Anthropic has no remote access to a self-hosted Claude Managed Agents server or to its log, so no inbound path from Anthropic is required.

Between the server and the workers, connections go in one direction. Workers are the programs that take work from the server and run the agent's shell and file tools in sandboxes, and they connect to the server. The server never opens a connection to a worker. Your applications also connect to the server. Plan the rules so that applications and workers can reach the server, with nothing opened from server to worker.